Lucía works in a monorepo and usually opens her terminal deep inside one service's folder. A colleague has sent her an export of scanner alerts, and she wants them checked against the real code, with fixes afterwards for those that survive.

The Claude Security plugin's Vulnerability Triage checks whether listed findings hold up, and two preparations come first. Because Lucía wants patches later, she must leave nothing uncommitted or untracked except the list itself. She also has to start Claude Code in the directory that the findings' file paths are relative to. That is usually the repository's root, so her customary subfolder may be the wrong place.

Then she enters the command with the list's path:

```text
/claude-security triage results.sarif
```

The list can be a SARIF 2.1.0 file or an earlier scan's `CLAUDE-SECURITY-<timestamp>/` directory, and it should come from somewhere she trusts. Patches require Git.